**First week with the Claude API, so forgive the basic question. I saw "ZDR" next to the feature that streams tool inputs piece by piece. What does it stand for, and is there any fine print?**

ZDR is short for zero data retention. The feature you mean is fine-grained tool streaming, which you switch on by setting `eager_input_streaming` to `true` on a user-defined tool in a streaming Messages API request, and it is eligible for ZDR.

There is fine print: restrictions apply to Covered Models. The feature itself runs on every model, but that broad availability doesn't remove the restriction on the ZDR side. Find out whether the model you call is a Covered Model before you treat the eligibility as unrestricted.